Attention is a company that builds a platform of AI agents for sales teams. The agents automate the administrative layer of sales: updating fields in the CRM (the customer relationship management system), writing follow-up emails and logging notes once a call ends. Anthropic's case study describes the platform's aim as action and not just transcription. Attention uses Claude, accessed through the Claude Platform, as the reasoning engine of the product.